The code compiles, yet the approval dialog in a veterinary clinic's stock-ordering assistant never opens. Its Java listener tries to spot Claude Managed Agents tool calls that are waiting for a decision with `call.evaluatedPermission().equals(BetaManagedAgentsAgentEvaluatedPermission.ASK)`.

That test compares against the wrong thing. In the Anthropic Java SDK, `evaluatedPermission()` on a tool-use event is compared with an `Optional`, not with the bare value. Wrapping `ASK` once, ahead of the loop, gives a value that can be reused in every check:

```java
import com.anthropic.models.beta.sessions.events.BetaManagedAgentsAgentEvaluatedPermission;
import java.util.Optional;

var ask = Optional.of(BetaManagedAgentsAgentEvaluatedPermission.ASK);

// inside the stream loop
if (event.isAgentToolUse()) {
    var call = event.asAgentToolUse();
    if (call.evaluatedPermission().equals(ask)) {
        System.out.println("Paused: " + call.name());
    }
}
```

`ASK` marks a call that paused under `always_ask`, or under `auto` with no determination. The same `ask` variable works for events read with `event.asAgentMcpToolUse()`.